**How are tool results formatted and sent back to Claude?**

*I expected to reply with plain text like "the stock is 140". Is there a proper structure, and how does Claude know which call it answers?*

There is a structure. For the Claude Messages API, build one `tool_result` block for every `tool_use` block in the response. Its `tool_use_id` takes the `id` of the call that it answers. The Python SDK type is `ToolResultBlockParam`:

```python
RECORDS = {"MUG-7": "stock: 140, weekly sales: 45, supplier: SUP-2"}

results: list[ToolResultBlockParam] = [
    {
        "type": "tool_result",
        "tool_use_id": block.id,
        "content": RECORDS.get(str(block.input["id"]), "Not found"),
    }
    for block in response.content
    if block.type == "tool_use"
]
messages.append({"role": "user", "content": results})
```

The results travel together as the content of one `user` message. Append the assistant's `response.content` to `messages` first, then this message.